Before a board meeting, a finance analyst at a pet supplies brand must explain how the value of the company's stock changed last month. The report she needs is very long, and she has little time to read every line for the largest changes.

Her company keeps its inventory and accounts in Fulfil, the ERP for growing e-commerce brands. Through the Fulfil connector, Claude can run any built-in Fulfil report and page through long results, so it can read past the first screen of output. The connector's listing gives a request that matches her task: "Run the inventory valuation report as of month end and summarize the biggest movers." The connector's tool list includes `list_reports`, `get_report_schema`, `execute_report` and `get_report_page`. She can phrase a request for any other built-in Fulfil report in the same way.